An exclusive first look at Anthropic's first agent product was one of the live demonstrations promised to viewers of a webinar that Anthropic presented with Box. The product was still in research preview when the session took place, and "first agent product" was Anthropic's own description of it. That product was Claude Code, and the webinar was "AI agents in the Enterprise," now offered on demand on claude.com.